Ten minutes after the terms were accepted, an account manager at a chess-coaching platform asks the developer whether Anthropic has cleared the clubs and schools on the client list yet. The Amazon Bedrock console still shows no way to switch the program on.

Two separate things are being mixed up. For zero data retention (ZDR) on Amazon Bedrock, Anthropic must approve the AWS account before it can opt in. That approval is about the account, not about the end customers. Checking which end customers are eligible and marking them is a separate step in the setup.

Approval can take a few minutes after the terms are accepted, and once it arrives, the **Zero Data Retention for Platforms** card shows **Opt in**. If it takes more than an hour, contact the Anthropic account team. Opt in only after all ineligible traffic has left the account.